# Glossary cards: five Claude Managed Agents terms

Each card covers one term from Claude Managed Agents, a beta product in which a stored agent configuration is run through sessions.

**Outcome.** An iterate loop graded against a rubric. The client sends a `user.define_outcome` event to define it, a grader assesses what the agent produced, and the evaluation is reported through `span.outcome_evaluation_*` events.

**Multiagent.** The agent-level setting for coordinating several agents, subagents or threads. It has this shape, with the `subagents` contents elided:

```
multiagent: {type: "multiagent_20261001", subagents: {...}, workflows: {type: "enabled"}}
```

It is paired with a line in the system prompt about workflow runs. Sessions of such an agent have session threads, and tool confirmations are cross-posted.

**Scheduled deployment.** The way to run an agent repeatedly on a cron schedule. Two objects make up the feature: deployments and deployment runs. Pause and auto-pause are supported, and deployments have budgets of their own, called deployment budgets.

**Session viewer.** A Console page for looking at a session with no code written. It displays the transcript, statistics per tool, the cost and the threads. Adding `?event={event_id}` to the link opens it at one specific event.

**`ant apply`.** A command of the `ant` CLI that treats agents, environments and skills as files under version control and works with `claude-lock.json`, where an agent's ID is recorded. An agent managed this way is changed by editing its file and running the command again, because an update made outside the files causes the next `ant apply` to refuse to run. The same CLI calls the API from a shell and offers `--transform` and `@file` inlining.